**Who can add teammates to a team**

Team management rests with a single session. A teammate handling a large piece of work has no way to create further teammates beneath it, so any plan that relies on a team inside a team won't work. Managing the group is reserved for the lead, the session that coordinates work and assigns tasks. Claude Code agent teams, which are experimental and off by default, have this as their no-nested-teams limitation.